**Q: We've decided quality comes first and have an existing Claude codebase. Which models are candidates, and what could trip us up?**

Three models suit a capability-first approach, where you begin with a highly capable model and optimize for efficiency later: Claude Opus 5.6, Claude Fable 5.2, and Claude Mythos 5.2. Claude Mythos 5.2 is available only to organizations verified through Anthropic's verification programs.

Keep these points in mind:

- Adaptive thinking is always on for all three models.
- Each model can have breaking changes, so look up your target model in the migration guides before you move existing code to it.
- If your organization has a zero data retention (ZDR) arrangement, check that model's data retention requirements before using it.